**Our system prompt tells Claude to only talk about hotel bookings. That makes our Claude Platform product non-promptable, right?**

No. On Claude Platform, a system prompt alone isn't enough. A non-promptable offering reliably limits the instructions that your customers ("end customers") give Claude, the output they receive, or both, and a limit counts only if guardrails in your product enforce it. Customers who can type their own requests are giving open-ended instructions even with your system prompt in place. Your case therefore depends on the output: the product must enforce that people get only what it allows, such as answers about their own bookings. If you're unsure, describe the inputs, outputs and enforcement to your Anthropic account team before launch, and treat the offering as promptable until they answer.